A consultant named Adaeze is preparing a writing-tone file for a board-reporting agent built on the Claude Agent SDK. She saved it as `executive.md` but typed `Executive` with a capital letter at the top, and a colleague reviewing the change flags the mismatch.

The colleague is right. The file is an output style, a markdown definition of how the agent writes for a given audience, stored in `.claude/output-styles/`. It opens with a simple frontmatter (a small metadata block) that has two fields: `name` and `description`. The `name` must match the file's name exactly, and the comparison is case sensitive. For `executive.md`, selected with `settings='{"outputStyle": "executive"}'`, Adaeze changes the `name` to lowercase `executive` and keeps a `description` beside it. Her `ClaudeAgentOptions` also needs `setting_sources=["project"]` for the file to be loaded.